A bookkeeper at a small landscaping firm opens her inbox to find two promotional messages, both claiming to come from Anthropic. One was sent from an address ending in claude.com, and the other from a domain she has never seen that merely has the word "Claude" somewhere in the middle. She wants a quick way to decide which one to trust.

The check is the ending of the sender's address. Anthropic sends all of its marketing emails from addresses that end in anthropic.com or claude.com, and this helps recipients identify legitimate marketing communications. The first message fits that pattern. The second does not, so it is not a marketing email from Anthropic. She should read the actual address through to its last characters, because the ending is what counts. This rule describes Anthropic's marketing emails specifically.